**Validating options in a hand-written request builder**

Ravi writes a Go wrapper that assembles JSON for his company's agents. He is adding support for the tools that let the model search its tool catalogue, and he needs to know which settings his validator should let through.

In the Claude beta Messages API, the BM25 tool search tool (`tool_search_tool_bm25`) and the regex tool search tool (`tool_search_tool_regex`) accept the same four optional fields beyond `type` and `name`: `allowed_callers`, `cache_control`, `defer_loading` and `strict`. The last two are booleans, and `cache_control` may be null. `allowed_callers` is an array whose values are `"direct"`, `"code_execution_20250825"`, `"code_execution_20260120"` and `"code_execution_20260521"`.

```json
{
  "type": "tool_search_tool_regex_20251119",
  "name": "tool_search_tool_regex",
  "allowed_callers": ["direct", "code_execution_20260521"],
  "defer_loading": false,
  "strict": true
}
```

One struct of optional fields can therefore serve both variants in Ravi's wrapper.